A hobbyist working in Google Colab has been typing his key straight into a notebook cell to reach Claude. He would like the notebook to look the key up by name, the way it already finds his database address.

The March 2024 Claude Cookbook tutorial on retrieval-augmented generation (RAG) with Claude and MongoDB reads the key through `userdata` from `google.colab`, which gives access to values stored in Google Colab secrets. It creates the client of Anthropic's Python library, `anthropic`, like this:

```python
from google.colab import userdata
import anthropic

client = anthropic.Client(api_key=userdata.get("ANTHROPIC_API_KEY"))
```

He first obtains a Claude API key from the settings page on the official Anthropic website, then stores it in Colab secrets as `ANTHROPIC_API_KEY`. The resulting `client` provides the methods for handling messages and accessing Claude models, such as `claude-opus-5-5` in that tutorial.